`cannot_sign_out_primary_owner` and `organization_not_enrolled_in_beta` are the two named 400 error codes of the beta Admin API endpoint `POST /v1/organizations/users/{user_id}/sign_out` for Claude Enterprise. The first says the member is the primary owner; the second says the endpoint isn't available to the organization. The code sits in `error.details.error_code` of the standard Claude API error shape:

```json
{
  "type": "error",
  "error": {
    "type": "invalid_request_error",
    "message": "...",
    "details": {
      "error_code": "cannot_sign_out_primary_owner"
    }
  },
  "request_id": "req_018EeWyXxfu5pfWkrYcMdjWG"
}
```